**A progress counter that hits 100% too early**

A progress counter for six delegated jobs in a Claude Managed Agents (beta) multiagent session jumps to six of six right after the coordinator hands out the work. The client opened each subagent's thread stream and counted every inbound-message event as a completed job. On a child thread's stream, though, the coordinator's task is itself an inbound message, so the counter was counting assignments. The event involved is `agent.thread_message_received`; the primary (session-level) stream records those same six tasks as `agent.thread_message_sent`. Treating `_received` as proof that a subagent finished misreads child streams.